**Allowing more retries in a Java application**

A Java program that needs more than the default two retries on errors such as 429 Too Many Requests can raise the count when it constructs its Claude API client. In the Anthropic Java SDK this is client configuration, passed as a number while building the `AnthropicClient`:

```java
AnthropicClient client = AnthropicOkHttpClient.builder().fromEnv().maxRetries(4).build();
```

Here the count is four, and the builder method that takes it is `maxRetries`.